**Briefing: questions about security in the Claude for Financial Advisors plugin**

Claude for Financial Advisors is a plugin from Anthropic that supplies financial advisors with workflows for Claude Cowork. These answers come from the security policy of its GitHub repository, anthropics/claude-for-financial-advisors.

*Does the plugin store client data?*
The policy states that it does not. The plugin holds no client data and runs no server of its own. Data moves through third-party connectors, which link to systems that the advisor's firm uses, and the repository's README.md lists them.

*Can a security problem be raised as a GitHub issue?*
Anthropic, which maintains the repository, asks people not to do that. Someone who discovers a security issue in the plugin is asked to report it responsibly rather than open a public issue.

*Where do reports go instead?*
They go to HackerOne, where Anthropic's security program is managed. A validated vulnerability is reported through the HackerOne submission form, and the guidelines for the program are published on Anthropic's HackerOne page, hackerone.com/anthropic.

*When may a reporter make a finding public?*
The policy follows coordinated disclosure and names two events: the release of a fix, and the passing of 90 days from the initial report. Anthropic asks reporters to hold off on public disclosure until the earlier of the two.

*How does Anthropic announce a fix?*
Anthropic says that once a fix is available, it will publish a security advisory on GitHub.